**ITU-R BT.601 formulas in the Zoom Video SDK WinForms guide**

ITU-R BT.601 is the conversion that the Zoom plugin's WinForms guide for the Zoom Video SDK applies to turn YUV420 values into RGB. The formulas use integer arithmetic: Y is offset by 16, U and V by 128, and each sum gets 128 added before a right shift by 8 bits. Red depends on Y and V, blue on Y and U, and green on all three.

```cpp
// YUV420 → RGB (ITU-R BT.601)
int R = (298 * (Y-16) + 409 * (V-128) + 128) >> 8;
int G = (298 * (Y-16) - 100 * (U-128) - 208 * (V-128) + 128) >> 8;
int B = (298 * (Y-16) + 516 * (U-128) + 128) >> 8;
```